**Adding system-level context partway through a Managed Agents session**

A developer may need to give an agent extra system-level context after its session has started, and have it apply to this turn and later ones. Claude Managed Agents (beta) handles this with an event. Build the usual SendEvents body used for `user.message`, then set the type to `system.message`. Support depends on the primary model: Claude Opus 4.8 and later accept it, among other models, while Claude Sonnet 5 is excluded.

```json
{"events": [{"type": "system.message", "content": [{"type": "text", "text": "Report all amounts in euros."}]}]}
```